Once a Python driver for Claude's beta browser toolset is written, running it takes three moves. Open it in a `with` block, as in `with MyBrowser(backend, url_policy=url_policy) as browser:`, where those names are your own class, wrapper, and URL check. Build a runner with `model="claude-opus-5-6"`, `max_tokens=1024`, `tools=[browser]`, your `messages`, `stream=True`, and `run_tools_eagerly=True`, the last so that calls need not wait for the response to end. The runner comes from `client.beta.messages.tool_runner`. Finally, loop over it:

```python
for stream in runner:
    print(stream.get_final_message())
```